**`sandbox_egress_restricted`**

`sandbox_egress_restricted` is an error code that `POST /v1/organizations/claude_code/managed_settings/rbac_group_default` can return, and it comes with HTTP status 403. It appears in the response body as the value of `error.details.error_code`. The endpoint updates the default Claude Code managed settings and is part of the Claude Code Managed Settings API, which is in beta and available to Claude Enterprise organizations only.